A batch script that asks Claude to search a database and report back has no reason to inspect each intermediate turn. It can let the beta SDK tool runner for the Claude API proceed to the point where Claude requests no more tools, which is where the runner's loop finishes. Most SDKs provide a single call for that. Depending on the SDK, look for `runner.until_done()`, `runner.runUntilDone()` or `RunToCompletion()`.